**Using your kernel details as an end-to-end test**

Your worker host's own kernel description, written to disk by the agent, demonstrates that a self-hosted sandbox for Claude Managed Agents (beta) is executing tools locally. Ask for it with this task: 'Write the output of "uname -a" to hello.txt in your working directory.' For a custom worker on Claude Models on Google Cloud (Anthropic managed), the file appears in that worker's working directory. For an `ant` worker whose `--workdir` is `~/workspace` on macOS or `/workspace` on Linux, open `~/workspace/hello.txt` or `/workspace/hello.txt`.